The admin console is one way to deliver Claude Code managed settings, the values that an engineer's own settings files can't override. Settings sent this way can include a `hooks` entry, which tells Claude Code what script to run. They can't include the script file itself. Mobile device management (MDM) therefore installs the script, such as `/opt/example-corp/claude-hooks/release-gate.sh`, on each machine.